Suppose an email or chat message gives you a principal name to put in the AWS KMS key policy for your customer-managed encryption key (CMEK) on Claude Platform on AWS. Don't use it. The policy is what grants access to your key, and the only name to grant it to is the one Anthropic publishes in its documentation: the AWS service principal `aws-external-anthropic.amazonaws.com`.